`ant apply --force` proceeds even where a Claude API resource was changed, archived or deleted outside your files, for example in the Claude Console. It overwrites the outside edit or creates a replacement, so check first that no one made changes worth keeping. `ant apply --prune` addresses another case in the `ant` CLI: resources still listed in the `claude-lock.json` lockfile that no file declares any more. It removes them, by archiving, or by deleting in the case of a skill.